Sending metadata-only Claude API spans from every workspace to an observability platform takes one admin-authenticated call in Python. You supply the platform's OTLP endpoint URL, its authentication headers, a content mode, and a workspace scope:

```python
client = anthropic.Anthropic()

created = client.organization.telemetry_destinations.create(
    endpoint_url="https://gateway.example.com/otlp",
    headers={"authorization": "Bearer YOUR_OBSERVABILITY_API_KEY"},
    traces={"content_mode": "metadata_only"},
    workspaces={"type": "all"},
)
print(created.id)
```

The result is an OpenTelemetry destination, identified by the printed `id`. This `create` method is part of the telemetry destinations API, whose other methods cover listing, testing, changing, and deleting destinations, plus adding or removing one workspace.